**Do I have to re-explain my project to Claude Code every time I start a new conversation?**

*I assumed each chat starts from zero, so I've been pasting the same project overview over and over.*

You can stop pasting it. Claude Code uses a special file called CLAUDE.md, which holds a summary of your project, and it includes that file as context in all future conversations automatically. You don't need to attach it or ask Claude to read it. This is how Claude remembers important details about the project from one conversation to the next. If the project has no CLAUDE.md yet, run `/init`, which scans the codebase and creates one. Then put the overview you keep pasting into that file.